When thinking is enabled on the Claude API, part of the `max_tokens` allowance can go to thinking, and those same tokens appear on the bill as output, occupy the context window, and draw on rate limits. These are thinking tokens. Their number may differ between two requests when Claude is deciding dynamically how much to allocate to thinking, a mode named adaptive thinking.